**Web search, web fetch and automatic code execution**

The web search and web fetch tools on the Claude API enable code execution automatically, in Anthropic's sandboxed container. For an application that already supplies a client-side shell tool, meaning one that runs in the developer's own environment, this adds a second execution environment that the model has to tell apart from the first. System prompt instructions that explain which environment is which, and that state is not shared between them, are especially important for this combination of tools.